A rounding error in a recipe-scaling app has been reported fixed twice and has come back both times. Its maintainer, Leila, wants evidence this time before she closes the issue.

For bug fixes, Anthropic's AI-native SDLC playbook (August 21, 2026) advises writing the failing test first, in a set order. Leila asks Claude to reproduce the bug as a test, run it, and confirm that it fails for the reason she expects. She commits that test. Only then does she ask Claude to make it pass without editing the test. A hook, which is a deterministic control on Claude's actions, can enforce the restriction by blocking edits to test files during the fix.

The playbook states its reasoning this way: "A test that existed before the fix, and that the agent couldn't rewrite, is proof the bug is gone."